**We run two OAuth apps on Claude Platform and share one service account's credentials across our backend. Can it bill any customer who has linked with us?**

No. Linked billing (beta) checks both the profile and the credential. The request has to name the user profile that the customer linked, and it has to authenticate in one of two ways: as the operator service account of the app the customer linked through, or with the access token of that connection.

If your backend authenticates as the other app's service account and the customer hasn't linked through that app, the Claude API answers 403 `user_profile_billing_not_authorized`. Fix the request by sending the right profile and credential. A new connection doesn't help here.